Each morning, the data engineer at a craft brewery distributor opens a Python notebook to see whether the overnight reorder agent started. She wants one cell for the whole history and another that shows only what went wrong.

The agent runs as a scheduled deployment in Claude Managed Agents (beta), and every trigger attempt leaves a deployment run record. The Python SDK lists them with `client.beta.deployment_runs.list` and sets the `managed-agents-2026-04-01` header automatically.

```python
# Full history
for run in client.beta.deployment_runs.list(deployment_id=deployment.id):
    print(run.created_at, run.session_id or run.error.type)

# Only the failures
for run in client.beta.deployment_runs.list(deployment_id=deployment.id, has_error=True):
    print(run.created_at, run.error.type, run.error.message)
```

The first loop prints the session ID for a run that succeeded and falls back to the error type for one that didn't. Adding `has_error=True` filters the second list to failures, so `run.error.type` and `run.error.message` can be read on each item.